An AI agent that needs to check index state, task state or storage state in RavenDB can do so once a diagnostics server has been aimed at the cluster. The same connection lets it examine cluster, database, and performance state, along with logs, support packages, and read-only data. The server that gives this view is the RavenDB MCP diagnostics server, a local plugin in the Claude marketplace.